**OK to paste the `sk-ant-api01-` string into our SIEM forwarder config?**

*Just created a key for the Claude Compliance API and the secret is still on my screen. The forwarder's config file seems like the handiest place for it.*

Don't put it there. A string starting with `sk-ant-api01-` is the secret of a Compliance Access Key, and it should never go into SIEM forwarder configuration or source control. Copy it into a secrets manager, as you would a production database credential.

Do that before leaving the page. The full secret is displayed only once, at creation, so you can't come back to claude.ai and read it again later.